**Two events that end an unattended eval loop**

Left to run, an eval loop on a Claude app needs a definition of done. One ending is stalled progress: the target gains less than a threshold, delta, for K rounds in a row, with K >= 3, since a pair of flat rounds proves too little. The other ending is damage elsewhere. In a cost-cutting loop that holds accuracy, for instance, accuracy is a guardrail metric, and a drop beyond noise stops the loop. Together these conditions form "until plateau," the recommended stopping option in `/claude-api hillclimb`.